During sprint planning in late June 2026, a team building a real-time meeting assistant debated whether to postpone a migration ticket. Their requests went to `claude-opus-4-7` with `speed: "fast"`, the setting that asks for fast mode. One engineer guessed that the worst case was slightly slower replies.

The guess was wrong for this model. Fast mode for Claude Opus 4.7 was deprecated on June 25, 2026, with removal set for July 24, 2026. After that date, requests to `claude-opus-4-7` with `speed: "fast"` would return an error. Claude Opus 4.6 was the model with the softer landing: from June 29, 2026, its fast requests ran at standard speed and standard rates with no error.

For the meeting assistant, the ticket had a hard deadline. The migration path was fast mode for Claude Opus 4.8, so the requests needed to move to that model before July 24, 2026.